**Q: I'd like the Claude Office add-ins to reach Microsoft Foundry with each person's Entra sign-in instead of a resource key. Which permissions and roles does that take?**

That is the keyless option of the Foundry direct connection path, in which Claude's Office add-in authenticates to your Microsoft Foundry resource with each user's Microsoft Entra ID token. It has two requirements:

1. Your organization's own Entra app registration, holding the Azure Cognitive Services `user_impersonation` delegated permission. An admin must consent to that permission.
2. The Cognitive Services User role on the Foundry resource, held by the users of the add-in.

Both are needed: the permission sits on the app registration, and the role sits with the users. The resource must also have at least one Claude model deployed under its default model ID.